**Q: Our agent runs in distinct stages: gather, analyze, then write up. Does a staged design like that fit the automatic summarization in Claude's Python SDK?**

It fits well, provided each stage can summarize its progress before the next one starts. The November 24, 2025 Claude Cookbook tutorial names multi-phase workflows as an ideal case for SDK-based context compaction. That feature, set with the `compaction_control` parameter, clears the conversation history once a token threshold is exceeded and resumes from a model-written summary. Since summaries drop some details, structure the work to be modular, with each phase building on summaries and not on raw details. If a later step critically depends on exact details from all previous steps, skip compaction. Opus 4.6 users are pointed to server-side compaction instead.